**Limitations of the `max_tokens: 0` pre-warm request: a reference list**

Pre-warming with `max_tokens: 0` writes a Claude prompt cache entry and generates nothing. The Claude API answers with `invalid_request_error` when the same request includes any one of these:

| Setting | Feature |
|---|---|
| `stream: true` | Streaming |
| `thinking.type: "enabled"` | Extended thinking |
| `output_config.format` | Structured outputs |
| `tool_choice` of `{"type": "tool", ...}` or `{"type": "any"}` | Required tool use |

All four share one cause: each implies that output will be produced, and a budget of zero tokens has no room for it.